**Troubleshooting PDF citations in the Claude Messages API**

The citations feature links Claude's statements to passages in a supplied document. The following entries cover problems that arise with PDFs.

**Symptom: a scanned PDF yields no citations.**
Find out whether the file has any extractable text. A scan that consists only of page images cannot be cited, because Claude can't cite images.

**Symptom: a hosted PDF yields no citations.**
Check the `document` block. A PDF at a web address needs a `url` source, with citations enabled alongside it. In Python the block looks like this:

```python
document = {
    "type": "document",
    "source": {
        "type": "url",
        "url": "https://assets.anthropic.com/m/1cd9d098ac3e6467/original/Claude-3-Model-Card-October-Addendum.pdf",
    },
    "title": "Document Title",
    "citations": {"enabled": True},
}
```

A URL is one of three ways to provide a PDF. Base64-encoded data and a Files API `file_id` are the other two.

**Symptom: the interface shows one page too many.**
Review how the code treats the page range. A PDF citation has this form:

```json
{
  "type": "page_location",
  "cited_text": "The exact text being cited",
  "document_index": 0,
  "document_title": "Document Title",
  "start_page_number": 1,
  "end_page_number": 2
}
```

The `end_page_number` field is exclusive, so this citation refers to page 1 and not to pages 1 and 2.

**Symptom: every displayed start page is one too high.**
The code may be adding 1 on the assumption that pages count from 0. The `start_page_number` field is 1-indexed and needs no such adjustment.